To declare that a Model Context Protocol (MCP) tool outputs a list, set `"type": "array"` at the top of its `outputSchema` and describe each element under `items`:

```json
"outputSchema": {
  "type": "array",
  "items": {
    "type": "object",
    "properties": {
      "id": { "type": "string" },
      "name": { "type": "string" },
      "email": { "type": "string", "format": "email" }
    },
    "required": ["id", "name"]
  }
}
```

Arguments are still an object, so `inputSchema` keeps `"type": "object"`, here with the property `"limit": { "type": "integer", "minimum": 1, "maximum": 100 }`. This pattern is the `list_users` example from SEP-2106 (created 2026-01-06, Final). Since pre-SEP clients may reject an array result, the server MUST send a `TextContent` block with the serialized JSON too.